At a podcast transcription startup, a developer writes a small status dashboard that shows which batch jobs and uploaded files exist. The dashboard currently borrows the production service's identity, so a bug in it could change real resources.

The startup calls Claude through Claude Models on Google Cloud (Anthropic managed), which is the Claude API run by Anthropic and accessed through a Google Cloud project. The role that fits the dashboard is `roles/claude.viewer`, shown with the display name Claude Viewer. It is read-only, and it grants every `get` and `list` permission on workspace resources. Those are the items that belong to a workspace, such as files, skills and batches.

The developer gives the dashboard its own identity and grants it `roles/claude.viewer` on the project. Creating or changing resources, including sending messages, needs `roles/claude.user` or `roles/claude.admin`.